# Comparison: standard and third-party deployments in Claude Desktop v6.6395.0

Claude Desktop v6.6395.0 (2026-11-17) didn't deliver every change to every kind of deployment. The table sets four changes side by side. "Standard" means an installation that isn't a third-party deployment.

| Change | Standard | Third-party |
|---|---|---|
| Waiting for the Claude Code download after an app update | Sessions wait | Only Code sessions wait |
| iPhone Duo in Code's iOS Simulator pane | Added, needs Xcode 27.1 or later | Not yet available |
| Remembered admin restrictions in Code | Applied | Didn't apply |
| Side panel for a connector's interactive app | Not listed for this release | Added in Cowork and Chat |

**The download wait.** After an app update, sessions began waiting for the Claude Code download where they could otherwise have started a much older copy left on the computer. Third-party deployments keep a fallback: if the download doesn't finish in time, an older copy still starts.

**iPhone Duo.** Developers could test an app on an iPhone Duo simulator in three positions: closed, half open and open.

**Remembered restrictions.** An admin can restrict the built-in browser and saved SSH passwords. Code started carrying those restrictions over from an earlier launch, so that they stay in force while the organization's settings are loading or are unreachable.

**The side panel.** The panel keeps the connector's interactive app open next to the conversation.